**The Day / Week / Month control**

Day / Week / Month is the sixth part of the short Operations page in the Claude for Manufacturing plugin's morning-plant-pulse skill. It controls only Output, Downtime, and Scrap, cost and quality. Week means Monday to Sunday around the selected day. Month means the 1st through the selected day, and it is marked "Partial month" until the last day. Clicking a day in any breakdown opens that day.